A ski-resort concierge app must repeat "only suggest beginner slopes" once older messages have been summarized away. Placing the reminder right under the summary looks natural, but that spot damages the turns that follow.

For on-demand compaction on the Claude API (beta `compact-2026-09-04`), the first request that carries the `compaction` block in place of the summarized messages uses this order:

```text
1. assistant: the compaction block
2. kept turns (appended since the compaction request)
3. user: the new turn
4. system: re-declared instructions and tool changes
```

The `role: "system"` message restores text instructions and any `tool_addition` or `tool_removal` that lapsed with the summary. Tool changes are left out when the block has a `tool_changes` field, which carries them itself. A system message between the block and the kept turns breaks the thinking in those turns. On later requests the message remains where it was first placed.